For $0.11 USD per task, 87.4% of coding tasks were solved, and $0.21 USD per task bought 92.8%. Those are the `low` and default `medium` effort results for Claude Opus 5.5 on Anthropic's SWE-bench Pro subset, where effort sets how much the model thinks, calls tools, and self-verifies. Higher up the scale, `high` reached 95.3% at $0.29 USD per task, and `xhigh` reached 96.7% at $0.74 USD in a single run. These prices count every task attempted, whether solved or not.